Letting insurance clients begin small, prove value and then scale is the reason for giving each agent just one job. One such agent might handle reserving, the setting aside of money for a claim; another might take first notice of loss at the point an accident is reported. In DXC Technology's Assure platform, as Anthropic's case study describes it, these purpose-built agents are called smart apps.